A bulk `marketplace update` in Claude Code updates your plugin marketplaces, the catalogs that plugins are installed from, with an exception for seed-managed ones. It skips each seed-managed marketplace and updates the others. Seed-managed means that an operator pre-populated the marketplace through `CLAUDE_CODE_PLUGIN_SEED_DIR`, which makes it read-only to Claude Code. Targeting one by name behaves differently: `claude plugin marketplace update <name>` fails with `Marketplace '<name>' is seed-managed (<dir>)`.